# Launch sign-off: questions a reviewer asks about an async tools agent

A refund agent on `claude-opus-5-6` is about to ship. Its custom `request_manager_approval` tool uses async tools on the Claude Messages API: the application answers the call with `status: "running"` and sends the decision later. The feature requires Claude Opus 4.8 or a newer model. The reviewer's questions follow.

**What stops `issue_refund` before the manager approves?** The acceptable answer points to application code. Claude carries on while the approval call runs and can call the refund tool in that window. A gate that depends on how Claude reads a tool result fails the review. The handler for `issue_refund` has to look up the approval itself and refuse without it.

**What happens when Claude has nothing to do while the manager decides?** It calls the wait tool (`wait_20261101`), which exists so that Claude needn't check on the work again and again or end its turn with nothing to say. If Claude has something to tell the customer, it can say so and end its turn. The loop must survive that case and send the decision in a new `user` message when it arrives.

**Is a `wait` call handled when no approval is pending?** It has to be. Once the wait tool is in `tools`, any response can contain a call to `wait`, whether or not a call is running, and the application answers it.

**Does any custom tool use the name `wait`?** An earlier version of this agent had one for spacing out emails. Such a tool isn't treated as the wait tool and can't appear in `tools` next to it, so the team renamed it `delay_email`.